A developer's code assistant keeps pulling up the wrong snippets, because a fragment cut from the middle of a file says little about what it belongs to. Before rebuilding her index, she wants evidence that adding descriptions to fragments helps.

Contextual Embeddings address this by adding relevant context to each chunk before it is embedded. The Claude Cookbook contextual retrieval guide (published September 13, 2024) evaluated the method on 248 queries over 9 codebases. Its metric, Pass@k, checks whether the correct "golden" item appears among the first k results. With contextual embeddings alone, the scores were:

- Pass@5: 88.12%
- Pass@10: 92.34%
- Pass@20: 94.29%

The baseline pipeline without added context scored about 87% at Pass@10, so contextualization raised that metric to 92%. These results came from codebases chunked by basic character splitting, and they were measured before any keyword search or reranking was added.